**Questions and answers: the SandboxAQ plugin for Claude**

*Where is the plugin found?*
It appears in the Claude marketplace under the name SandboxAQ. The address of the listing is claude.com/marketplace/plugins/sandboxaq, and the plugin can be added to Claude through the link labeled "Add to Claude".

*How does the listing sum up the plugin?*
A one-line tagline sits beneath the name: "Large Quantitative Models for scientific discovery". Large Quantitative Models, or LQMs, are SandboxAQ's scientific models.

*What does the plugin make possible?*
SandboxAQ's LQMs become accessible through large language models. According to the listing, "Researchers can access frontier scientific AI in natural language, moving faster from hypothesis to breakthrough."

*How many tools does it include?*
Seven tools are listed for the SandboxAQ plugin.

*What are they called?*
The list opens with AQCat. Four tools follow whose names begin with "Aqpotency": AqpotencyPotency, AqpotencyScreen, AqpotencyScan and AqpotencySelectivity. The last two are Check Job Status and Check Job Results.

*Whose claim is the statement about moving faster?*
The statement that researchers move faster from hypothesis to breakthrough comes from SandboxAQ's marketplace listing, which presents it alongside natural-language access to the LQMs.